Renaming a variable in one file calls for direct work, while three unrelated investigations that share no state can be split up. When a model such as Claude Opus 4.6 delegates too often, the prompt can draw that line. Direct work covers simple tasks, sequential operations, single-file edits and anything where context must carry from step to step. Delegation covers tasks that can run in parallel, tasks that need isolated context and independent workstreams. This division is what Anthropic's sample prompt for subagent usage, meaning delegation to specialized agents, spells out.